To hold on to a Claude artifact, open it and use export or download where that is offered, because a link alone can stop working. It won't load once the artifact is no longer available, or during a period when the organization has artifacts turned off or unavailable. It also needs a sign-in from an active Claude account with access to that artifact. These rules govern the links listed in a Team or Enterprise organization data export.